**QuickDesign CLI: the `brand` commands**

The `brand` group of the QuickDesign CLI (`@quickdesign/cli`, whose README sits in the quickdesign folder of the anthropics/claude-plugins-community repository) contains two commands. `scrape <url>` is a synchronous scrape that returns a website's colors, fonts, logo and description. `dna <url>` runs the full Brand DNA extraction via Claude, streamed over SSE (server-sent events). By default `dna` prints the final JSON, while `--output events` emits NDJSON (newline-delimited JSON) of every frame, a mode meant for agents.

```
quickdesign brand scrape <url>
quickdesign brand dna <url> [--output json|events]
```